**Our dashboard counts every `terminated` Claude Managed Agents session as a failure, and the numbers look awful. Is that the right way to read the status?**

It isn't, and it may be inflating your failure count. A session becomes `terminated` in two different situations: on completion, or because of an unrecoverable error. The status value is the same in both, so on its own it says nothing about success or failure. Fetch the session by its ID to tell the two cases apart, and classify it from there.

What `terminated` does guarantee is finality. The session has ended, the state is irreversible, and the session is unusable from then on. It will not go back to `idle` or `running`.